**Q: I've used the Claude app for a while, and I remember voice chats being tied to the Haiku model. Am I remembering that right?**

Yes. Until Anthropic's update of July 23, 2026, voice mode in the Claude apps ran only on Claude Haiku. Anthropic chose Haiku for spoken conversation because of its speed. The company described the trade-off in its own words: running on Haiku "kept conversations quick, but not always deep." The July 23, 2026 update added Claude Opus and Claude Sonnet to voice mode, two models that Anthropic describes as designed for hard problem-solving.